**Allow Auto mode (`autoModeEnabled`) when a model gets no review**

**Allow Auto mode**, the `autoModeEnabled` key in Claude Desktop on 3P, should be turned off if the Amazon Bedrock Mantle provider doesn't review actions for a model that users need by the time Claude Code's built-in safety check ends on February 16, 2027. Turning it off removes Auto mode from the Claude tab and the Code tab once each user quits and reopens Claude Desktop.